**The two gates of the ap-processor skill**

The ap-processor skill in Anthropic's Small Business plugin treats staging coded bills and proposing a payment as two separate approvals, each with its own question. The coding gate asks whether to stage bills as unpaid bills, as in "Stage 19 bills totaling USD 41,208 as unpaid bills in QuickBooks?" The payment gate asks whether to pay specific bills from an account on a given day, as in "Pay these 11 bills, USD 22,140 out of the operating account on Thursday?"